**Q: Planning to try the two highest effort levels on Claude Sonnet 5.5. Anything to change in the request first?**

Check the `thinking` field. If your request sends `thinking: {"type": "between_tools"}`, the setting that makes Claude Sonnet 5.5 respond without thinking first, it will return a 400 error at `xhigh` or `max`. That type works only at `low`, `medium` and `high`. At the top two levels, use adaptive thinking, which is the model's default mode.

Also decide how you'll judge the trial. On Claude Sonnet 5.5, `xhigh` and `max` belong only where your evals show a quality gain, so run the same evals at a lower level and compare. Leave room in `max_tokens` as well, because thinking counts toward that limit. The level itself goes in `output_config.effort`.